**How do I tell when another participant turns their camera on or off in the Zoom Video SDK for Web?**

Listen for `peer-video-state-change`. It fires when a peer's video goes on or off, and its payload is `{action: 'Start'|'Stop', userId}`, which gives the direction of the change and the user involved. The Zoom Video SDK for Web has three other video events. A change in a video stream raises `video-active-change` with `{state: VideoActiveState, userId}`. A change in capture state raises `video-capturing-change` with `{state: VideoCapturingState}`. When video dimensions change, `video-dimension-change` delivers `{width, height, type}`.